**Making a cost code available on Claude Code sessions**

For developers to put a tag on Claude Code sessions outside a project, or on standalone chats and Cowork sessions, the tag has to allow it first. That permission is one of the prerequisites for beta reports with chat and session tags in the Usage and Cost Analytics API, which eligible Claude Enterprise organizations can use. An owner grants it at https://claude.ai/admin-settings/tags in claude.ai by choosing **Required** or **Optional** for the tag's **Chats and sessions** setting.